Someone who records meetings with Vibe Bot or Vibe Dot and wants that record available inside Claude can find a plugin for it in the Claude marketplace. Through it, Claude gains access to the meeting transcripts, the summaries, the action items and the memos tied to those meetings. The plugin that does this is called Vibe AI.